Reasoning first, summary afterward: that is the fixed order inside every `thinking` block when a Claude API request goes to Claude Sonnet 5.6 or Claude Opus 5.6. A team that searches for a request option to make the summarized reasoning appear while the model is still working won't find one, because none exists for these two models. Text describing the reasoning shows up only after that block's reasoning is complete. These are the summaries that don't stream, returned when `display` has the value `"summarized"`.